Priya connects to an MCP server in one terminal window, opens a second window, and finds that commands work there too. She never copied a password between them and wants to know what authorised the second window.

This is shared mode, the default for the MCP Inspector's mcpdo tool (v2). The `mcpdo` command that starts the background daemon, `mcpdod`, generates a random 256-bit token and passes it to the daemon in its environment. The daemon then publishes the token to a file called `mcpdod.token`, with mode `0600`, in the daemon directory (default `~/.mcp-inspector`). Any `mcpdo` command run by the same user can read that file, which is how her second window authenticated.

The trust boundary is therefore the filesystem permissions on `mcpdod.token`. It is the same same-user boundary that the daemon's socket has.